`/status` is the Claude Code command to run when you want to check what your organization enforces. Its `Setting sources` line names the managed source that applies to you. Managed settings are settings your organization deploys. When an organization manages Claude Code, some settings are decided for you, and nothing you put in your own settings files changes them.